The network allowlist of the standalone Claude Science desktop app is managed either by the organization or by each member individually. In the Compliance API's effective organization settings, the settings currently enforced for an organization, `claude_science_managed_network_allowlist_enabled` is true in the first case and false in the second. A member may also have Claude Science work stored on their computer under a different sign-in. Whether they can bring that work into their account in the organization is reported by `claude_science_local_work_import_enabled`.